# Worked example: a Java request helper, from SDK v2 to v3

A support tool uses the Claude API Java SDK to assemble a request from a system message, a user message made of content blocks and Claude's previous reply. Version 3 sends API version `2026-10-21` and gives each message role its own class.

```java
// v2
builder.addSystemMessageOfBlockParams(List.of(ContentBlockParam.ofText(textBlock)));
builder.addUserMessageOfBlockParams(userBlocks);
builder.addMessage(previousReply);

// v3
builder.addSystemMessageOfBlocks(List.of(textBlock));
builder.addUserMessageOfContentBlockParams(userBlocks);
builder.addMessage(previousReply);
```

**Line 1** changes name and element type. System content is now `SystemMessageParam.Content`, the class that `addSystemMessage` takes, and its blocks are `TextBlockParam`, so the `ContentBlockParam.ofText` wrapper goes away. Beta code uses `BetaSystemMessageParam.Content.SystemMessageContentBlock`, which offers `ofText`, `ofToolAddition` and `ofToolRemoval`.

**Line 2** is a rename, and `addAssistantMessageOfContentBlockParams` is the assistant equivalent. These names hold on the builders of `MessageCreateParams`, `StructuredMessageCreateParams`, `MessageCountTokensParams` and `BatchCreateParams.Request.Params`. They also replace the v2 beta methods ending in `OfBetaContentBlockParams`.

**Line 3** stays. `addMessage` still accepts a `Message` or a `MessageParam`. `Message.toParam()` and the `String` forms of `addUserMessage`, `addAssistantMessage` and `addSystemMessage` are likewise untouched. The JSON matches v2's, except that a beta system message puts `role` ahead of `content`.

The helper also logs each message. `role()` needs no edit, and `content()` yields a `MessageContentParam`. On that class `BlockParams` (beta: `BetaContentBlockParams`) turns into `ContentBlockParams` in `ofBlockParams`, `blockParams()`, `isBlockParams()`, `asBlockParams()` and `visitBlockParams`. In beta, `content()` is an `Optional<BetaMessageContentParam>`, because a system message can lack content. To call `_role()`, `_content()` or `_additionalProperties()`, go through `asUser()`, `asAssistant()` or `asSystem()` first.